A developer who wants a ready-made setup for a common automation scenario with Claude Code Action, such as reviewing every new pull request, can find one already written. Each such solution pairs working examples with details of the configuration and a statement of the outcome to expect. These solutions are collected in the "Solutions & Use Cases" guide, stored at `docs/solutions.md` in the anthropics/claude-code-action repository on GitHub.